A skill file opens fine from Marek's laptop, yet it never reaches the analysts who use Claude in Excel. Marek maintains the bootstrap endpoint that supplies admin-provisioned skills to the Claude for Microsoft 365 add-in, which his bank deploys on Amazon Bedrock.

He should read the `reason` on the warning log record `Bootstrap skill failed to load`, which the add-in sends to the organization's OpenTelemetry collector. `TypeError` usually means the browser gave the add-in no response, or only part of one. The causes to check are a network that blocks the host, missing CORS headers, and a server that redirects. A skill `url` must use HTTPS, must not redirect, and needs CORS for `https://pivot.claude.ai`. The value `url_refused` points at the entry itself: its `url` is not a valid HTTPS URL, so Marek would correct the address in the `skills` array.